We got a cease-and-desist letter last week. I assumed the IP Legal plugin for Claude only writes those letters for the side sending them, so it's no use to us, right?

It handles your side too. The IP Legal plugin's `cease-desist` skill has two modes. Send mode drafts a cease-and-desist letter, and receive mode triages one that you received, which is your situation. The sending half is meant for asserting your rights against an infringer, and the demand letter it drafts is calibrated to your enforcement posture. For the letter sitting on your desk, receive mode is the one to use.